**How does an MCP server know whether the client can do LLM sampling?**

It checks for the `sampling` field in the client's `ClientCapabilities`, the object describing what that client supports. In Model Context Protocol (MCP) version 2026-07-28, a client that supports sampling from an LLM includes this field. The smallest declaration, for baseline support, is:

```json
{
  "sampling": {}
}
```

Two optional sub-fields add detail: `context` signals support for context inclusion through the `includeContext` parameter, and `tools` signals support for tool use through the `tools` and `toolChoice` parameters.

Keep in mind that `sampling` is deprecated as of protocol version 2026-07-28 (SEP-2577). It stays in the specification for at least twelve months.